An evening student who works days as a paralegal has little patience for command syntax and wonders whether he can simply ask to be tested on rules. With the law-student plugin from anthropics/claude-for-legal, he can. Its flashcards skill is meant to be used when someone says "drill flashcards", "make flashcards from" or "quiz me on cards", or otherwise wants to memorize rules.

If he prefers to be explicit, `/law-student:flashcards` takes arguments in this pattern:

```
[subject] [--generate | --drill | --review | --stats | --session <n>]
```

The subject comes first, followed by one flag that picks the mode: creating cards, drilling them, browsing the deck, viewing progress, or running a focused session of a set number of cards.